**Q: Claude just opened the skill-creator review page in my browser. How do I move between test cases, and what do I press once I've finished commenting?**

Move through the test cases with the prev/next buttons or with the arrow keys. When you are done, click "Submit All Reviews", which saves all of your feedback to `feedback.json`. This is how the eval viewer works in the skill-creator skill from Anthropic's claude-plugins-official repository, where the viewer is created by the `generate_review.py` script. After submitting, go back to the conversation and tell Claude that you have finished. The skill then has Claude read `feedback.json` and focus its improvements on the test cases where you had specific complaints.